`thinking` and `redacted_thinking` blocks should all be left out of the conversation when a new message thread (beta, Claude Messages API) is created with a changed `system` or `tools`. On Claude Fable 5.2 and 5.1, Claude Mythos 5.2 and 5.1, Claude Opus 5.6 and 5.5, Claude Sonnet 5.6 and 5.5, and Claude Haiku 5.5, that change invalidates the blocks and the create request can return a 400. Omitting them avoids the error, and the model then answers without that earlier reasoning.